A developer at a property-management group is building a small admin panel where office leads first view, and later edit, how Claude is configured in their Slack channels. She has to file one clear request for credentials and isn't sure whom to ask.

The panel calls the Claude Tag API, which entered beta on October 23, 2026 for Claude Enterprise organizations only. Claude Platform (Claude Console) organizations can't use it. Each call to its `/v1/organizations/claude_tag/` endpoints takes two things.

The first is an Admin API key with the `read:claude_tag` or `write:claude_tag` scope. The organization's primary owner creates that key in claude.ai, so her request goes to that person and names the scope: `read:claude_tag` for the viewing release, `write:claude_tag` once editing ships. The second is the beta header `experimental-claude-tag-2026-10-21`, which she adds in her own code.